**Directory entries that have no linked account yet**

An agency's directory can sync a person to Claude for Government over SCIM before that entry is linked to an account. If the person already has an account, their sign-in continues to work. If they are new, they need either a sign-in rule that covers them or a provisioning rule, matched on a synced directory group, that places them in an organization. Tenant administrators see these unlinked entries under **Synced, not routed**, inside **Provisioning rules (SCIM)** on the Identity and access page.